`~/.zshrc`, `~/.bashrc` and `setx` are the places and tools for storing `ANTHROPIC_API_KEY`, the API key variable read by the Claude Platform `ant` CLI, so that it survives between terminal sessions. On bash, append the export line to the startup file and source that file:

```bash
echo 'export ANTHROPIC_API_KEY=sk-ant-api03-...' >> ~/.bashrc
source ~/.bashrc
```

A zsh user does the same with `~/.zshrc`. On Windows, use PowerShell instead, and open a new terminal afterward for the change to take effect:

```powershell
setx ANTHROPIC_API_KEY "sk-ant-api03-..."
```